**My worry with agent memory is that the model will just hoard everything indiscriminately. Isn't that what happens when memory is a pile of files, as in Claude Managed Agents?**

Anthropic reported the opposite. When it announced built-in memory for Claude Managed Agents in public beta, it said that with filesystem-based memory its latest models at that time saved memories that were more comprehensive and well organized. It also said those models were more discerning about what to remember for a given task. In this design, memory mounts directly onto a filesystem and Claude works with it through bash and code execution. The claim is Anthropic's own observation and covered the models it called its latest at the announcement.